A sneaker reseller doesn't want to be the one who spots a sixth finger on the hand holding his shoe. The QuickDesign skill, found in the anthropics/claude-plugins-community repository, makes Claude check before he is asked.

The skill warns that banana (Nano Banana, listed as `nano-banana-2` in its example plan) and other image-edit models routinely produce anatomical glitches: severed wrists, floating hands, six-fingered grips, double earrings on one ear, mismatched eyes, distorted mouths and props phasing through hands. Claude is told to inspect the rendered image with the Read tool before surfacing it for approval. If something is clearly broken, Claude regenerates immediately without asking, at about 12 credits, and shows the reseller an image only when it is reasonably confident the picture is clean.